The dismiss job in the pull request review crew (`pr-review-crew` in anthropics/claude-quickstarts) runs on a `/crew dismiss` comment and immediately lists the finding in the crew's comment, showing who dismissed it and why. The rest takes effect on the crew's next run on that pull request, which comes with the next push or a retarget: the finding drops out of the fixes on offer and stops counting toward the exit code. It remains in the comment, marked as dismissed and by whom. The number of people who must approve never goes down because of a dismissal.